Build spread is the range of eval scores across artifacts generated from one unchanged prompt. In one hillclimb (an iterative edit-and-re-run loop used to improve a Claude-powered app), three builds of the same prompt spanned about 7 points, while rescore noise on the train mean was near ±1.4. Every edit in that climb had been compared against a single baseline build. As a result, the loop could not distinguish any of the edits from the default.